**Q: Bitrise MCP plugin: can it kill a build? Clear caches? Webhooks?**

Yes to all three, going by the tools that the Claude marketplace lists for Bitrise MCP, the plugin for managing mobile CI/CD (continuous integration and continuous delivery) on Bitrise from an AI assistant.

Stopping work is split between two tools: `abort_build` for builds and `abort_pipeline` for pipelines. For caches, the plugin lists `delete_all_cache_items`. For webhooks, it lists `create_outgoing_webhook`, whose name specifies an outgoing webhook. Three of these match areas in the plugin's description, which says that the Bitrise MCP Server can trigger and monitor builds, manage artifacts and caches, and orchestrate pipelines.